**After an Inference hooks file check finishes, what does the check itself hang on to?**

It retains neither the file nor the payload describing it. File checks are the beta part of Inference hooks, for Claude Enterprise organizations, in which your AI security server (an HTTPS service you or your vendor operate) allows or denies some uploads on claude.ai. The payload sent for each covered file is called a file frame.

Once the verdict is in, the file check keeps no copy of either the file or that frame. Its own records also leave out the file's name, its labels and its content. This matches how the Inference hooks system treats prompts and responses, where it keeps no copy of the content.